**Q: We're setting up two agents in Claude Managed Agents. One has to look things up online for every task; the other handles whatever the team throws at it. Same web settings for both?**

No. The deciding test is whether the job, as it's described, needs the web. Your lookup agent passes that test, so set `enabled` to true on `web_search`, `web_fetch`, or both, depending on which the work calls for. The catch-all agent is general-purpose and open-ended, so both of its web tools stay disabled. Tell its users how to switch them on instead.

In the Java SDK, the enabled version of search on the agent toolset builder looks like this:

```java
.addConfig(BetaManagedAgentsWebSearchToolConfigParams.builder().enabled(true).build())
```